Anthropic's guide "The AI investment firm" includes a back-office part on investor relations. It describes four kinds of work that investor relations and fundraising teams do with Claude: drafting due-diligence questionnaires, drafting investor letters, preparing for meetings and producing materials. The materials it names include factsheets, one-pagers, pitchbooks and annual-meeting decks, and the meetings it describes are those with allocators.